**Briefing: what a plant receives after asking "can you connect X"**

The custom-connector skill in Anthropic's Claude for Manufacturing plugin fixes the shape of its reply to a plan or "can you connect X" request. Step 4 of the skill tells Claude to lead with the decision and to report before building anything. The reply has five parts, in this order:

1. The recommendation for each system in plain words (vendor MCP, API, database view, scheduled export), why, and that it is conditional on what is still open.
2. An honest connection status: nothing is connected, what the run confirmed, and each open condition.
3. Three first questions.
4. A short comparison of manual, export and API: what each gives, needs, how it breaks, and a provisional effort.
5. The location of the connection plan.

About 250 words precede the comparison table. There is no tier-by-tier walk, and the reply never claims a check the plan does not show.

The questions number three, "not a questionnaire", and each is labelled with who answers it. The skill's examples are the ERP administrator (version, hosting, whether the licence includes API access), the MES developer (where the data lives, whether hours are measured or backflushed), and the person asking (what the data is for, how fresh it must be).

The plan is saved as `connector-output/connection-plan.html`, one file saved over the last run's. With no way to write a file, Claude prints it below the comparison. Per system it holds the tier decision record, with each rung and the call that checked it (or *not checked*, and why), what was ruled out, the sources and the proposed field mapping.

Readiness stays conditional. Phrases such as "works today", "available now" and "nothing needed from IT" are barred unless the run saw evidence, and every field mapping remains *proposed, unverified* until instance evidence exists.